While brainstorming in a Chat conversation in Claude Desktop on third-party (3P), a game developer writes, "Great plan. Now spin up a coding session and refactor the repository in the background." Claude doesn't launch anything.

A Chat conversation cannot escalate into an agentic session. The tools that launch Code sessions or dispatch background agent tasks are removed from Chat, which gives Claude a deliberately small set of tools for quick questions and drafting. When a request needs capabilities that Chat doesn't have, Claude says so and suggests starting a task instead.

The developer therefore starts the task himself. Tasks and Code sessions have access to granted folders and a code-execution environment, which is what the refactoring work needs.